A tab that has stopped filtering, or an anatomical structure that refuses to highlight, does not require you to open the code of a Claude-built tool and hunt for the bug. Claude is able to follow the logic and locate the problem on your behalf. It needs one of two inputs in the chat: a description of the behavior on screen, or the error message pasted directly.